Egress substitution for `environment_variable` vault credentials in Claude Managed Agents (beta) replaces an opaque placeholder with the real secret as a request leaves the sandbox. Its reach is request headers and the request body, nothing else. A secret embedded in the URL path is never substituted, which means path-secret endpoints can't be vaulted. Slack incoming-webhook URLs are an example. Switch such integrations to header-based auth: for Slack, call `chat.postMessage` with a bot token in the `Authorization` header.